# Code review: importing a Claude Desktop MCP entry into Claude Code

A teammate wants everyone on the project to use a Model Context Protocol (MCP) server in Claude Code. The vendor's instructions target Claude Desktop, and the teammate proposed this command:

```bash
claude mcp add-json "team docs" '{"mcpServers":{"team docs":{"url":"https://mcp.example.com/mcp"}}}'
```

**Comment 1: remove the wrapper.** A block written for another client uses the wrapper key and entry shape that Claude Code reads, so the contents carry over. However, `claude mcp add-json` expects the object inside `mcpServers`, not the wrapper itself.

**Comment 2: declare the transport.** This entry has a `url` and no `type`. Claude Code treats any entry lacking `type` as a stdio server, meaning a local process, so this one fails. Add `"type": "http"`, `"type": "sse"`, or `"type": "ws"`, whichever matches the endpoint. This endpoint is HTTP.

**Comment 3: rename the server.** Normally the entry's key serves as the server name. The key `team docs` contains a space, and a name should use only letters, numbers, hyphens, and underscores. `team-docs` qualifies.

The corrected command is:

```bash
claude mcp add-json team-docs '{"type":"http","url":"https://mcp.example.com/mcp"}'
```

**Comment 4: this still isn't shared.** The command writes to local scope by default. To share the server with the team, add `--scope project`, or put the entry under `mcpServers` in `.mcp.json` at the project root and commit that file:

```json
{
  "mcpServers": {
    "team-docs": {
      "type": "http",
      "url": "https://mcp.example.com/mcp"
    }
  }
}
```

The wrapper key belongs in this file even though the `add-json` argument omits it.